**Q: I like collecting skills and have switched on dozens of them in Claude. Lately things feel sluggish. Is there a point where I have too many on at once?**

There can be. Anthropic's "The Complete Guide to Building Skills for Claude" lists too many skills enabled simultaneously as a cause of large context issues, whose symptom is a skill that seems slow or responses that have degraded.

The guide advises evaluating whether you have more than 20–50 skills enabled at the same time. It recommends selective enablement, meaning that you choose which skills to turn on, and it suggests considering skill "packs" for related capabilities.